A complete verification run for the Access Transparency transparency log (beta, read through the Compliance API) has eight steps in a fixed order. The verifier (1) fetches the verifier key set, (2) establishes the latest checkpoint, which is the log's signed Merkle tree commitment, (3) checks that checkpoint's origin line, and (4) verifies its signatures. It then (5) proves the log is append-only, (6) proves each event is included, (7) re-checks events it saw before, and (8) saves the verified checkpoint with a record of every verified event. What step 8 stores serves as evidence and as the next run's starting point.